**The token field on a refusal in fallback credit**

The token field that Claude's fallback credit beta adds to a refusal can fail to deliver a token in two ways, and each points somewhere different:

- Missing field: send the `fallback-credit-2026-07-01` beta on the first request.
- `null` value: most commonly, the request read nothing from the cache.

For the refusal at hand the action is identical either way, because there is nothing to redeem: retry without a token.